`read_resource` is the function you implement in a Python Model Context Protocol (MCP) client to enable access to resources, the information an MCP server exposes for direct inclusion in prompts. It makes a request to the MCP server and then processes the response according to its MIME type. Two imports come first:

```python
import json
from pydantic import AnyUrl
```

The function uses `json` to parse content whose MIME type is `application/json`, and it uses `AnyUrl` to wrap the resource URI when making the request.